A vending-machine operator wants its restocking agent to be halted without human action when it does something dangerous. On self-hosted Claude Managed Agents, automatic pause in risk detection covers this, and only an administrator can turn it on.

Not every flagged session contributes. A session counts toward automatic pause when all three conditions hold:

- Its risk level is **High risk**.
- It was created in the last 24 hours.
- It hasn't been dismissed.

A High risk session from three days ago is flagged but doesn't count.

Restarting depends on who stopped the agent. Anyone who can update an agent can pause and resume it. The exception is an agent that risk detection or an administrator paused, which only an administrator can resume. The operator should make sure an administrator is reachable whenever restocking can't wait.